Whether a sandboxed process can reach a server depends on the server's domain, and the content of the traffic is not otherwise examined. That is the scope of the network filtering in Anthropic Sandbox Runtime (srt): it restricts the domains that processes are allowed to connect to and goes no further into what crosses the proxy. For this reason srt's README makes users responsible for putting only domains they trust into their policy.